# Decision Guide: Probes and Symptoms in a Zoom Web Component View App

The Zoom plugin in Anthropic's knowledge-work-plugins repository includes a preflight runbook for Meeting SDK Web Component View. It first confirms five areas (integration surface, required credentials, lifecycle order, event/state handling, and cleanup and upgrade posture) and then moves to quick probes, a fast decision tree and source checkpoints. This guide covers the probes and the tree.

## Run the three probes

- Does init/auth succeed before any attempt to join or start?
- Does the join/start flow complete once on the target platform, with no stale state?
- Do the core media controls for audio, video and share respond to the expected events?

## Match the symptom

| Symptom | What the runbook says to check |
|---|---|
| 401 or signature errors | Backend signature claims, time skew, or an app credentials mismatch |
| The UI loads but cannot join | A wrong role, ZAK or password field, or invalid meeting data |
| Random event behavior | Listeners attached multiple times or detached too early |

Each row directs attention to a different part of the integration. With a 401 or a signature error, the suspects are the claims in the signature that the backend generates, a skew in time, and app credentials that do not match. When the interface appears but the join fails, the runbook turns to what was supplied for the join: the role, the password field, the ZAK (the credential it lists for host start flows) and the meeting data itself. For events that seem random, it points to how listeners were managed, either added more than once or removed sooner than they should have been.